`ClaudeOrchestratorCircuitBroken` is a critical-severity sample Prometheus alert that fires when sessions are blocked from spawning in a Claude Code self-hosted environment (public beta on Team and Enterprise plans). It reads metrics from the orchestrator, the optional process that starts runners as sessions queue, and needs the condition to hold for 1 minute. To respond, read each session's error in the Activity tab, fix the cause, then select Retry.

```yaml
- alert: ClaudeOrchestratorCircuitBroken
  expr: max by (namespace) (claude_code_self_hosted_orchestrator_queue_circuit_broken_sessions and on (instance) max_over_time(claude_code_self_hosted_orchestrator_connected[2m]) == 1) > 0
  for: 1m
  labels: {severity: critical}
```